Before choosing a Claude model for a spreadsheet-editing agent, a finance tools startup runs both candidates through its eval. One scores far lower, and many of its failed attempts end at the same spot: the test runner refuses the way it formats tool calls.

The `/claude-api hillclimb` workflow classifies failures per model before any gap is quoted. A failure mode that only one model triggers, such as a tool-calling convention the harness (the code running the eval) rejects from that model, is treated as a harness bug confounding the comparison. It is not a capability difference.

The final report therefore gives the gap twice: once with those attempts included and once with them removed. The startup can then see how much of the difference comes from its own runner.